**Interactive pages still appear after a setting is switched off**

An agency administrator turns off **Advanced file analysis in Chat** for Claude Desktop on Claude for Government. The next day a budget analyst shows him a small clickable chart that Claude produced in a Chat conversation, and he suspects the change did not take effect.

The chart is an artifact, an interactive page that Claude writes, and its appearance is expected. The file-analysis steps in Chat run shell commands and model-written code inside the sandbox, a dedicated local virtual machine. Artifacts take a different path: the Claude Desktop application displays them on the user's device, outside the sandbox. For that reason they remain available even when **Advanced file analysis in Chat** is off.

Seeing an artifact is therefore no evidence that the setting failed. He can tell staff that artifacts continue to work in both Chat and Cowork.